**Added a category, resent, got a 400**

*We responded to a Safety Case with `["cyber"]`, then realized a second category applied and sent it again. The error says `case_closed`. I figured the latest submission overwrites the old one?*

It doesn't. Anthropic counts the first response to a Safety Case, whether it came through the beta Safety Cases API or as a file, and that response closed the case.

A 400 error with `error.details.error_code` set to `case_closed` is what the API returns when a closed Safety Case receives a valid response other than the one it already has. Your `["cyber"]` response stands. Sending that original response again would return 200 and change nothing, while any other valid version gets the same 400.